The `filename` and `title` fields in the Compliance API Activity Feed are always empty or omitted on file, project document, and artifact activities. This has held since September 24, 2026, and it extends to activities recorded before that date. To get a file name, project document name, or artifact title, look it up by the ID on the activity, using a Compliance Access Key with the `read:compliance_user_data` scope.